For making a real website, changing it and putting it online from within a conversation, the Claude marketplace lists a plugin built for that purpose. Its listing sums up the job in one sentence: "Build, edit and publish real websites from the conversation." The plugin that carries this description is called Sitelas, and its listing appears among the plugins in the marketplace on claude.com.